A new hire at a logistics company opens Claude Desktop's Code tab on his work-issued Windows laptop. In the menu where he picks where Claude runs, the entry for his own computer is gray and can't be chosen. Hovering over it shows **Disabled by your organization**. He wonders whether his install is broken.

That menu is the environment selector, and the grayed-out entry with this tooltip means his administrator has turned off local sessions, the ones that run on your machine with direct access to your files.

On Windows, the WSL entry, which runs Claude inside a WSL 2 distribution, is grayed out the same way, though its availability on managed devices is governed separately.

To keep working, he chooses an SSH or cloud environment in the selector, or contacts his IT team.